**Design note: role ordering in a Claude API `messages` list**

A chat service built on the Anthropic Python SDK stores each conversation itself, since the Claude Messages API is stateless and, without a message thread, needs the entire history on every call. This note records which ordering constraints the history builder enforces and which it leaves alone.

**Enforced: the list opens with `user`.** The API requires the first message to have that role. The builder verifies this before each request.

**Not enforced: strict alternation.** Messages with the same role may follow one another, and the API combines them into a single turn. The builder therefore has no code to join strings or insert placeholder replies. This list is valid:

```python
messages = [
    {"role": "user", "content": "My name is Alice."},
    {"role": "user", "content": "What's my name?"},
]

response = client.messages.create(
    model="claude-opus-5-6",
    max_tokens=16000,
    messages=messages,
)
```

**Conditional: `system` entries partway through.** A message with `role: "system"` may appear mid-conversation, and using one requires no beta header. The allowance covers supporting models only, so the builder accepts such entries just for models confirmed to support them. It does not relax the opening rule: position zero still belongs to a `user` message. The system prompt that applies from the start goes in the `system` argument of `client.messages.create(...)`.